A greenhouse-advice app runs on Claude Sonnet 5.5. Growers chat steadily, and about one turn in twenty comes after a walk to inspect the plants. The developer already pays for hour-long storage of the conversation and wants a cheaper option.

Keep-alive requests may provide it. These are small extra requests sent during a pause to refresh the 5-minute prompt cache, which holds the repeated prompt prefix for cheaper reads. Anthropic sent them with `max_tokens` set to 1.

In Anthropic's triage benchmark on Claude Sonnet 5.5 (September 24, 2026, pauses of 6 to 32 minutes), keep-alive averaged 16% less than the 1-hour cache setting with 5% of turns paused and 8% less with 10% paused. The advantage holds only for occasional pauses. With a pause of 6 minutes or more before every turn, keep-alive cost more than the 1-hour setting.